### Asking a session for its events on demand

Not every tool that watches a Claude Managed Agents session needs live updates; a debugging script may only want the type and ID of each event when it runs. For that, Python code requests the events and loops over the `.data` attribute of the response. The Anthropic SDK is the recommended route, ahead of hand-built HTTP with `requests` or `httpx`. The method to call is `client.beta.sessions.events.list`.

```python
listing = client.beta.sessions.events.list(session_id=session.id)
pairs = [(event.type, event.id) for event in listing.data]
```